Test runs for a trivia-night question generator are supposed to hit a fake server on the developer's machine. The test setup exports `ANTHROPIC_BASE_URL` and a dummy `ANTHROPIC_API_KEY`, yet the fake server never records a single call.

The generator uses the SDK client for Claude Models on Google Cloud (Anthropic managed), and that client ignores three environment variables: `ANTHROPIC_API_KEY`, `ANTHROPIC_AUTH_TOKEN`, and `ANTHROPIC_BASE_URL`. It authenticates with a Google access token. Its base URL comes from `ANTHROPIC_GOOGLE_CLOUD_BASE_URL`, and when that's unset the URL is derived from the project, location, and workspace ID.

The `ant` CLI matches the SDK on the address: it doesn't send requests for this offering to `--base-url` or `ANTHROPIC_BASE_URL`, and its flag for this setting is `--google-cloud-base-url`. It differs on credentials, since it can use an API key or authentication token instead of the Google Cloud settings. Leave those unset when running `ant`.